`onSessionClosed` is the Zoom Video SDK UI Toolkit event listener for a session that has ended, and `destroy()` cleans up the toolkit instance. The `ui-toolkit/web` skill in the partner-built Zoom plugin pairs them in a single line of its minimal example:

```javascript
uitoolkit.onSessionClosed(() => uitoolkit.destroy());
```

Two of the skill's must-remember rules cover this pattern. One says to always call `destroy()` on cleanup, and the other says never to skip the `onSessionClosed` cleanup.